**Did Cox's AI rollout change how quickly it can test things?**

According to Matthew Shorts, who runs the infrastructure organization at Cox Communications, iteration sped up. In Anthropic's June 29, 2026 case study on Cox's work with Claude and Accenture, he contrasted the old pace of about a hundred tests in a year with a new pace of at least that many in a single day. "You're not doing traditional A/B testing where you do a hundred a year," Shorts said. "You're doing a hundred or more a day, because you've been able to make those changes that much quicker and with less risk."